**FAQ: which harness habits resist an append-only rewrite?**

Claude models with preserved thinking (Claude Fable 5.1 and 5.2, Claude Mythos 5.1 and 5.2, Opus 5.5+, Sonnet 5.5+, Claude Haiku 5.5) sign each `thinking` block against the system prompt, tools and messages before it. Editing any of those invalidates later blocks.

*Why does my summarizer break turns it never touched?*
Keep-tail compaction summarizes old turns and replays recent ones verbatim, but the thinking in those recent turns was generated with the full history present, so it fails. Background compaction fails likewise for every turn produced above the swap point. Neither has a client-side append-only form without the `compact-2026-09-04` beta.

*What can I do without that beta?*
There are four choices:
- Use server-side compaction or context editing, where the product can.
- Send only the summary and the new turn, replaying nothing older.
- Keep the scheme and strip thinking from retained turns, deterministically and on record.
- Keep the scheme and send `drop_block`, which drops the failing blocks.

*Can `tool_addition` update a tool's description?*
No. Under the `mid-conversation-tool-changes-2026-07-01` beta it works by reference and cannot say "same tool, new description". A connector whose tool list differs after a reconnect has no natural append-only form either. The strict route needs a new name: declare the revision under it with `defer_loading: true`, announce it through `tool_addition`, and retire the old name through `tool_removal`.

*Is that renaming the recommended fix?*
It is not. Without the `inline-tools-2026-09-15` beta, the recommendation is to freeze each tool's text for the whole conversation and replay it, which is stale but valid. With that beta, send the changed definition by value.